In message threads on the Claude API, `fallbacks` (the field for the server-side fallback beta) is all or nothing: include it on each request of the thread, or on no request. The thread doesn't store a turn written by a fallback model, and the API might skip a fallback model. The tool runner has its own condition. It works with `fallbacks` when you don't stream, but a stream can fail after a fallback.